To create a working Amazon S3 bucket for Enterprise Frontier Safeguards (EFS), deploy the CloudFormation file obtained from the Claude Console and leave it unmodified. A quick way to spot the wrong file is the string `o-xxxxxxxxxx`, which stands in for Anthropic's AWS organization ID. A template containing it is the read-only copy published in Anthropic's documentation. That copy's header explains how to deploy, but it is meant only for review and must never be deployed.